A trial run of encrypting Claude Enterprise data with your own AWS KMS key belongs in a separate organization, for two reasons. Once added, the key stays, with no option to remove it or substitute another. Every user is affected too, since some features turn off or change. Both effects come from adding a key under customer-managed encryption keys (CMEK).